Omar runs Claude Code with permission prompts bypassed. Notes posted back by his own hook reach Claude immediately, while a note from an unrelated script waits for his approval.

Both go to the session's inbox socket, part of cross-session messaging (v2.1.224 or later on macOS and Linux, v2.1.234 or later on native Windows). Socket messages pass through the same inbound controls as any other peer message, with one exception. When no `crossSessionInbound` value applies, Claude Code delivers a message that it verifies came from the session's own child processes, such as a hook or Bash command.

Verification uses process evidence or the `CLAUDE_CODE_MESSAGING_TOKEN` value sent in the connection's auth line. If Claude Code can verify neither way, it treats the message as asserting no permission class, so a session that bypasses permission prompts holds it for approval.